**Approval of custom request header names**

A custom request header name is one you type under **Custom header** in Claude's **Add custom connector** dialog rather than picking from the list. Anthropic reviews and approves each such name before Claude sends it to a third-party server. The review exists so that connector configuration can't be used to send arbitrary header names. Claude rejects the save with an error when the name isn't approved, and you request approval by contacting Claude support.